In a university lab, research technician Kenji wrote a small program that reads instrument logs on his workstation. It runs only on that machine and has no public address. He would like Claude to use it so that he can stop pasting log excerpts into conversations.

A self-built tool that runs locally connects to Claude as a desktop extension, the connection type that runs on the user's computer. It is available in Claude Desktop and Claude Code, and not on web or mobile. For build instructions, Kenji should read the MCPB guide, which covers local connectors.

The connector building docs serve the other case, remote connectors. They would apply if Kenji's tool had a public URL: he would then add it as a custom remote connector, and it would be available on all Claude surfaces.